**Case study: a refactoring agent whose slow tasks were simply long**

A developer ran a code-refactoring agent on the Claude API, unattended and with thinking on. A few jobs took far longer than the rest, and an occasional one looped without finishing. Four options came up.

Hedging was rejected first. A hedge starts a second attempt at a deadline and keeps the faster one, which is expected to help mainly when slowness comes from stalls or sampling variance. These jobs were slow because the repositories were large, and a second attempt would have faced the same long work.

Cutting `max_tokens` was rejected next, although the developer had seen it suggested as an output limit. With thinking on, that cap covers thinking and tool calls as well as text, so a low value risks a request that ends with nothing answered. It stayed as a backstop only.

A task budget was adopted, because it suits unattended loops. All requests in the loop spend from one token allowance, and the model watches the remainder fall. The developer accepted that this limits seconds only indirectly and followed two precautions. The value was set above what healthy jobs needed, since an overly tight budget can make the model quit early or shrink the job. It was also fixed for the whole task, since a mid-task change invalidates the prompt cache.

For the looping jobs, the code capped calls per task. A cap alone is a crude stop that cuts the work off, so the turn before it carried a last-call message announcing that the next call was the final one. That gave the model the chance to deliver an answer.